**Q: What's the URL to see all the threads in a Managed Agents session if I'm on Bedrock?**

Use the List Session Threads endpoint of the beta Managed Agents API on Amazon Bedrock. It's a GET request:

```
GET /anthropic/v1/sessions/{session_id}/threads
```

Put your session's ID where `{session_id}` appears, and the call returns the threads that belong to that one session. On Bedrock the path carries an `/anthropic` prefix before `/v1`, so a complete URL looks like `https://bedrock.$AWS_REGION.amazonaws.com/anthropic/v1/sessions/$SESSION_ID/threads`, with your AWS Region in the host name. The response holds the threads in a `data` array, plus a `next_page` cursor when more results remain.